Impressive AI demos make one startup founder suspicious, because they rarely say which model was used or what failed along the way. He wants examples that disclose those details.

The GitHub repository anthropics/claude-code-playground, maintained by the Anthropic DevRel team, builds that disclosure into each entry. Every entry has its own `README.md` based on `_template/README.md`, and it covers five things: what the entry shows, a demo, how it was built, how to run it and its limitations. The part on how it was built names which publicly available model was used, the prompts and what did not work.

Before an entry is added, it also goes through a pre-flight checklist, kept in `_template/PREFLIGHT.md`. The founder can read both files in `_template/` to see the format and the checks that every entry follows.